An identity engineer designed her configuration service to issue a fresh gateway token on every request and cancel the previous one. That design would invalidate the token that a user's Claude pane in Excel is still using.

The service is the bootstrap endpoint for Claude for M365, deployed through an LLM gateway. The add-in makes an extra bootstrap call to refresh skills when a user selects New chat, starts a first message, or opens a list of skills. From that response it takes only the `skills` array and applies no token or other setting. Tokens from earlier calls must therefore remain valid until they expire.

She should also expect repeats. The add-in retries such a call up to three times when the endpoint can't be reached or answers with a 5xx, 408, 425, or 429 status. Skill file downloads are not retried.